A freelance developer, Tomasz, is writing an MCP server for a bicycle rental shop and cannot decide where his tools should be set up or which line of code should start the server object. In v2 of the MCP TypeScript SDK (`@modelcontextprotocol/server`), the answer is a factory: a `createServer()` function that builds a fresh `McpServer` and registers every tool, resource and prompt on it. Registration happens inside that function, never on a shared instance outside it.

Tomasz does not call the factory himself. He hands it to a transport entry point, `serveStdio` or `createMcpHandler`, and the entry point makes the call.

```typescript
import { McpServer } from "@modelcontextprotocol/server";
import { serveStdio } from "@modelcontextprotocol/server/stdio";

function createServer(): McpServer {
  const server = new McpServer({ name: "example-mcp-server", version: "1.0.0" });
  // register every tool, resource and prompt here
  return server;
}

serveStdio(createServer);
```

This pattern comes from the mcp-builder skill's Node/TypeScript v2 guide in the anthropics/skills repository.